A Claude user can't hand doubled holiday usage or an unused limit reset to someone else, and neither one is worth any cash. Fraud, abuse or breaking Anthropic's terms can lead to their removal. Should Anthropic alter the offer or stop it ahead of its January 3, 2027 end date, the notice will appear in the app. These conditions are the terms of the Holiday 2026 usage promotion.